Diego is adding a button to his sales demo booking tool that lets a rep link a Zoom account. He needs to know what the server should do when someone clicks it.

In "Building a SaaS App with Zoom OAuth Integration", a guide in the partner-built Zoom plugin for Claude (Anthropic's knowledge-work-plugins repository), a `/connect-zoom` route starts the authorization. It generates a state value, saves it in the session as `req.session.oauthState`, and redirects the user to Zoom:

```javascript
app.get('/connect-zoom', (req, res) => {
  const state = generateSecureState();
  req.session.oauthState = state;
  
  res.redirect(
    `https://zoom.us/oauth/authorize?` +
    `response_type=code&` +
    `client_id=${CLIENT_ID}&` +
    `redirect_uri=${REDIRECT_URI}&` +
    `state=${state}`
  );
});
```

The redirect to `https://zoom.us/oauth/authorize` carries four query parameters: `response_type=code`, `client_id`, `redirect_uri` and `state`. The state is kept in the session so the app can verify it in the OAuth callback, which protects Diego's reps against CSRF attacks.